Section 6.1.2 of the FDA Clinical Protocol Template, found in the anthropics/healthcare clinical-trial-protocol skill, asks for the starting dose and schedule of the study intervention and control product, including the maximum and minimum duration for participants who continue in the study. Its example is oncology: in some trials for participants with no available therapeutic alternatives, intervention continues even after disease progression. For that case the template suggests considering alternative designs that let participants roll over to a continued treatment arm, with appropriate instructions to guide implementation.